A team behind a podcast editing app lets Claude start long audio exports in the background and report when they finish. Occasionally the session ends with no report while an export is still going, and the code treats that as a normal finish.

The thing to check is the stop reason, which says why a Messages API response ended. Stop reasons such as `max_tokens` and `refusal` end an async tool loop early. That loop is the application code that runs slow tools in the background and sends their results later, on models that support async tools.

The app should handle these reasons explicitly. For `max_tokens`, raise `max_tokens` in the request and run again. Whenever the loop stops, add unsent final results to `messages`, stop the work of each running call, and end that call with a `tool_result` whose `status` is `failed`. Save `messages` afterward if the conversation will be sent again.